**When an old Claude Code background session won't resume**

After a computer has been switched off for several weeks, opening an old background session in Claude Code may not bring its conversation back. If the session ended while the background service was off, transcript cleanup can have removed the saved conversation in the meantime. Resuming that conversation is what opening the row usually does, and with no transcript left, the alternative would be to re-run the original prompt unasked. Claude Code, since v2.1.248, declines to do that and reports `This session's saved conversation is no longer on disk`.